`getBaseUrl()` on `FoundryBackend` no longer exists in the Claude Java SDK release for Claude API version `2026-10-21`. Its replacement is `baseUrl()`, which reports the URL that requests go to. That URL is either the base URL you configured or the one built from the resource, and it ends in `/anthropic`.

```java
// backend is a FoundryBackend
backend.baseUrl();
```